New on-call engineers at a ski-resort booking assistant keep escalating every numbered trace-export error to the same person. She decides to write them a cheat sheet.

The numbers come from OpenTelemetry delivery on the Claude API. Hovering over **Failing** in a destination's **Delivery** column in the Claude Console shows the HTTP status that the team's trace endpoint returned. The likely causes are:

- **401 or 403:** the authentication header is wrong.
- **404:** the path is wrong in the **OTLP endpoint URL** or the **Traces endpoint URL**.
- **408, 429, or 5xx:** the endpoint was overloaded, limited the request rate, or had an error. The API retries these later, a limited number of times.
- **Another 4xx:** the endpoint refused the request, for example over its size or format.

If all deliveries fail for 24 hours, the API disables the destination.